To compare how several generations of Claude Opus summarize patent abstracts, a research-tools developer is writing an evaluation loop and needs the exact IDs to iterate over. Claude Platform on AWS offers seven Claude Opus models, with IDs matching the first-party Claude API:

| Model | ID |
| --- | --- |
| Claude Opus 5.6 | `claude-opus-5-6` |
| Claude Opus 5.5 | `claude-opus-5-5` |
| Claude Opus 5 | `claude-opus-5` |
| Claude Opus 4.8 | `claude-opus-4-8` |
| Claude Opus 4.7 | `claude-opus-4-7` |
| Claude Opus 4.6 | `claude-opus-4-6` |
| Claude Opus 4.5 | `claude-opus-4-5` |

Claude Opus 4.5 is the only one of the seven marked deprecated, so the developer should flag it in the results. Retirement dates follow the first-party Claude API's lifecycle schedule. An organization with a Zero Data Retention arrangement should check that it applies to Claude Opus 5.6 before including that model.